A unit test in a plant-nursery inventory project keeps failing. It creates an agent in Claude Managed Agents, then asserts that the `model` value in the response equals the one it sent:

```json
{"id": "claude-opus-5-6", "effort": "high"}
```

The agent was saved correctly, and the assertion is too strict. Create and update responses echo `effort`, the effort level, in object form, so the string `"high"` comes back as `{"type": "high"}`. The response also fills in `model` fields that the request omitted with their default values, so it can hold more than was sent.

The test should compare individual fields: check `id`, then read the `type` inside `effort` and compare it with `"high"`. Requests may use the object form too, since `effort` accepts either a level string or an object such as `{"type": "high"}`.